Reviewers record their own check of each value in the tabular-review skill's workbook by picking `✓`, `✗` or `?` from a dropdown. The column for this is left empty by default, and one sits after every pair of a data column and its hidden `_source` column in the `Review` sheet. Anthropic's Excel Output Spec, in the corporate-legal plugin, labels it `Verified`.